A video editing assistant has a tool that renders a preview clip, and rendering is slow. While it runs, the whole conversation stalls, even though Claude could be drafting captions or picking the next cut.

Async tools in the Messages API are made for slow calls like this one. The application answers the tool call right away, Claude keeps working, and the application sends the tool's result when it is ready.

In the editing app, the sequence has three steps. Claude calls the render tool, and the app starts the job and responds immediately. Claude moves on to the captions in the meantime. Once the render finishes, the app delivers the actual result for Claude to use.